Part numbers on an exploded diagram in a bicycle-components catalog are barely legible in a full-window capture. A repair shop's lookup agent needs both the overall view and a sharp look at one corner.

Claude's browser use tool (`browser_toolset_20260801`) has a member for each. `screenshot` captures the viewport and returns an `image` block. `zoom` returns a cropped, upscaled `image` of one `region` and exists for closer inspection of small text or controls. The region is written as `[x0, y0, x1, y1]` in viewport pixels:

```json
{ "region": [420, 180, 700, 360] }
```

The shop's application does the cropping and upscaling, since it runs the browser. It should check the coordinates against its viewport, which the API doesn't do. These two members are the only ones whose results require an `image` block.